**Q: Click-by-click, please: how is the default workspace picked for a Claude Linked billing app?**

Start by saving an operator service account, the non-human account your back end uses to call the Claude API, because the workspace setting stays hidden until one is saved. Then, in the Claude Console with the Admin role:

1. Open the app's **Client authentication** tab.
2. Under the operator service account, find **Default workspace for platform auth mode OAuth tokens** and click **Choose workspace**.
3. Select a workspace that isn't archived and that has the service account as a member.
4. Click **Save**.

When in doubt, the built-in workspace named **Default** always qualifies, because every service account belongs to it. Linked billing is in beta, so behavior can change.